**Does Claude Enterprise spend show up once a day like the activity stats, or can I watch it closer to live?**

It arrives sooner than the daily activity snapshots in most cases, but it isn't live. The cost and usage endpoints of the Claude Enterprise Analytics API have their own freshness model: data is typically available within 4 hours of the underlying usage and might take up to 24 hours.

A number that has appeared isn't necessarily settled. Values can change later, and no fixed date marks a month's values as final, so a dashboard should be able to overwrite figures that it fetched earlier.

These endpoints (`usage_report`, `cost_report`, `user_usage_report`, and `user_cost_report`) are legacy but still supported. New integrations should use the Usage and Cost Analytics API.